# The Frontend Scaffold in Anthropic's Long-Horizon Coding Agent Demo

Anthropic's GitHub repository anthropics/riv2025-long-horizon-coding-agent-demo holds an autonomous agent system that builds full-stack applications from GitHub issues using AWS Bedrock AgentCore and the Claude Agent SDK. It was built for the AWS re:Invent 2025 demo. The repository is now archived and no longer maintained, and its code is provided as-is for reference.

One directory in it, `frontend-scaffold-template`, is a React + TypeScript + Vite template. Its README calls it "a minimal setup to get React working in Vite with HMR and some ESLint rules." HMR stands for hot module replacement, and ESLint is the tool that applies the lint rules.

## Fast Refresh plugins

The template README says that two official plugins are currently available, and both provide Fast Refresh. They differ in the tool they rely on: `@vitejs/plugin-react` uses Babel, while `@vitejs/plugin-react-swc` uses SWC.

## Lint rules for production

For anyone developing a production application, the template README recommends updating the ESLint configuration to enable type-aware lint rules. The change is made in the `extends` array, where `tseslint.configs.recommended` is removed and a type-checked set takes its place:

```js
extends: [
  // Remove tseslint.configs.recommended and replace with this
  ...tseslint.configs.recommendedTypeChecked,
  // Alternatively, use this for stricter rules
  ...tseslint.configs.strictTypeChecked,
  // Optionally, add this for stylistic rules
  ...tseslint.configs.stylisticTypeChecked,
],
```

The three entries play different parts. `recommendedTypeChecked` is the direct replacement, `strictTypeChecked` is the alternative for stricter rules, and `stylisticTypeChecked` is an optional addition that covers stylistic rules.